**After upgrading the Agent SDK (TypeScript), my `query()` dies with a `TypeError` when I push a control message into the prompt stream. Bug?**

It's intended behavior. Claude Agent SDK for TypeScript 0.3.346 changed prompt streams and `Query.streamInput()` to refuse control messages. The refusal is a `TypeError`, and it ends a `query()`, so a single control message in the prompt stream is enough to stop the run.

One kind of item is handled differently: `update_environment_variables` items are skipped with a process warning. If your app sends those through the stream, look for that warning, because the items are not applied. On 0.3.346, keep control messages out of both the prompt stream and `Query.streamInput()`.